A documentary assistant editor returns from a shoot with hours of unsorted footage, and the director keeps asking things like which wide shots were taken at the harbor. He needs a catalog before he can answer. The VideoDB connector for Claude organizes footage by creating shot lists, which are records of each shot with descriptive fields. The listing names location, shot size, subjects and activities as examples of those fields. The same connector also finds relevant footage across the user's whole VideoDB library, beyond a single file. So the editor can ask Claude to build a shot list with location and shot size for the new material, and later ask it to locate harbor footage anywhere in the library.